The server already holds the chat for a debate-practice app, so its developer assumed repeated history would be cached automatically. Message threads, a Claude API beta, don't cache anything by themselves. Prompt caching still depends on breakpoints that the developer places.

A top-level `cache_control` on every request covers each turn. The API attaches it to the last cacheable block in that request's `messages`, so the turn reads prior conversation from the cache and writes the new exchange.

```python
turn = client.beta.messages.create(
    model="claude-opus-5-6",
    max_tokens=1024,
    cache_control={"type": "ephemeral"},
    messages=[{"role": "user", "content": "Rebut my second point."}],
    thread={"type": "continue", "previous_message_id": last_id},
    betas=["message-threads-2026-08-12"],
)
```

The field in this Python call is fixed: a value differing from the create request returns a 400 with `thread_fingerprint_mismatch`. Caching begins only when the conversation with `system` and `tools` reaches the minimum cacheable length.